The developer of a home-appliance help bot switches on source references for the product manuals and compares usage before and after. The manuals and the questions are unchanged, yet each request now shows somewhat more input tokens, and she suspects that her code is sending something twice.

The rise is expected. Setting `"citations": {"enabled": True}` (Python syntax) on `document` blocks in the Claude API's Messages API adds a small number of input tokens for two reasons. The feature makes additions to the system prompt, and it chunks the documents. Chunking divides content into the smallest units that Claude can cite, which for plain text and PDF documents means sentences.

She should allow for slightly higher input usage in her estimates. Token counting works together with citations. On the output side, the quoted passage returned in `cited_text` is not counted as output tokens.